Every Friday, an HR analyst at a retail chain signs in to Claude Academy, opens the Org reports page, and downloads the list of who is enrolled in what. She can do this because she has analytics access, but she would rather have the company's software collect the data. She wonders whether an automated feed would match her download.

It would match closely. According to Anthropic's Claude changelog, the Admin API endpoint `GET /v1/organizations/academy/enrollments` lets an organization's own software read nearly the same enrollment records that people with analytics access can already see and download on the Org reports page. The changelog says "nearly the same," so she should not assume the two are identical. The endpoint is read-only and is available to eligible Claude Enterprise organizations.